An API key or other credential given to Claude Tag is not attached to every request Claude sends out. Agent Proxy, the layer that adds credentials outside the sandbox, first compares each outbound request with a set of match conditions. Those conditions determine whether a given credential may go on that request. Each credential carries its own set, and Claude Tag calls it a rule.